**Tracing a 400 on session creation to a tool name**

When a new Claude Managed Agents (beta) session comes back with a 400 error, the tool names of three sets of agents are worth inspecting:

1. The session's agent, with any overrides applied.
2. Agents in the `predefined_agents` list of `subagents`.
3. Agents in the `predefined_agents` list of `workflows`.

That list appears as `predefinedAgents` in the Java and PHP SDKs and `PredefinedAgents` in C# and Go. A single match anywhere is enough for the refusal, and the match is a custom tool prefixed `ant__`.